**Q: The response for my Claude Tag Bundle rule shows `"condition": null` inside `match`. That looks like a handy extra filter. How do I fill it in on create?**

You can't through this API. In the Bundle Domain object that the Claude API's beta endpoint `POST /v1/organizations/claude_tag/bundles/{bundle_id}/domains` returns, `match.condition` is a CEL expression that the covered requests also fit, and it is null when there is none. The Bundle Domain API reports the field but cannot set it.

A Bundle Domain is the network rule that allows or blocks requests in the sessions that can use a Bundle. To narrow one at creation, use the fields that the request's `match` does accept: `hosts`, `methods`, `path_patterns` and `ports`.